Spending in a `claude -p` run or an Agent SDK session accumulates across prompts, which makes a budget refusal different from a turn-limit refusal, whose count resets with a new prompt. A Claude Code mod gains nothing by trying the call again, because the answer stays `the run is past its --max-budget-usd limit`. What helps is more budget: a larger `--max-budget-usd` value when starting the run, or a raised spend limit in the Agent SDK. Without that option, the mod should give up on the call.